When a new workspace is created with Anthropic-managed storage, findings from Anthropic's automated misuse checks on its prompts and responses can be examined by a person at Anthropic. That person belongs to one small, specialized group of approved reviewers, the only group that handles such findings. The arrangement is the default for these new workspaces, and the group's access lasts only as long as the setting stays enabled. Its name is Anthropic Human Review.